**The `display` option of `thinking` (Claude API, Claude Sonnet 5.5)**

`display` is a key in the `thinking` parameter that determines whether the reasoning text can be read. On Claude Sonnet 5.5 it defaults to `"omitted"`, which returns thinking blocks whose text is empty. Setting it to `"summarized"` returns a summary of the reasoning. In the Python SDK, that text is in `block.thinking`:

```python
thinking = {"type": "adaptive", "display": "summarized"}  # pass as thinking=

for block in response.content:
    if block.type == "thinking":
        print(block.thinking)
```